**Q: I mostly work on the measurement side of TikTok ads. I heard the TikTok for Business plugin for Claude has tools for apps, pixels, conversions and reports. Did I hear correctly?**

You did. In the Claude marketplace, the TikTok for Business plugin lists three app tools: `app_info_get`, `app_list_get` and `app_optimization_event_get`. It also lists `pixel_list_get` and `custom_conversion_list_get`, and its reporting tool is `report_integrated_get`. These six are part of the 24 tools on the listing. Performance reporting is one of the four core advertising functions that the listing says the TikTok for Business MCP Server exposes as tools, where MCP stands for Model Context Protocol.